**Q: Our backend runs the tool loop itself on top of the Claude API. A teammate says we need to move to Claude Managed Agents to get non-blocking tool calls. True?**

No. For an application that runs its own tool loop, the feature to use is async tools on the Messages API.

Async tools in Claude Managed Agents are meant for Managed Agents sessions. That version is in beta on select models, and you enable it by setting `async_tools` to `{"type": "enabled"}` when you create a session. The agent then writes short scripts that call its tools, and Anthropic's servers run those scripts. Since your backend owns the loop, the Messages API version is the one that matches your design.